`budget_tokens` remains the correct Claude API setting on models where adaptive thinking isn't available. Claude Opus 4.5 and Claude Haiku 4.5 are such models: extended thinking, with its fixed thinking budget, is the only thinking mode they have. Leave the budget in place until the application moves to a model that offers adaptive thinking. Note that Claude Opus 4.5 is itself deprecated. This Python SDK request sets a budget on Claude Haiku 4.5:

```python
client = anthropic.Anthropic()

response = client.messages.create(
    model="claude-haiku-4-5-20251001",
    max_tokens=16000,
    thinking={"type": "enabled", "budget_tokens": 10000},
    messages=[{"role": "user", "content": "What is 18% of 250?"}],
)
```